**Can I test whether an image avoids resizing without running inference on Claude?**

*Ideally as a preflight step. Some of our images are base64, and others are URLs or file IDs.*

For the base64 ones, yes. The Claude API's Token counting endpoint respects the `transformations` field. Include `"transformations": {"oversized_image": "error"}` on an embedded image block, and counting rejects an image that would be resized in the same way as the Messages API. You learn whether it fits before any inference runs.

That preflight isn't available for the others. Counting doesn't fetch images given by URL or file ID; it rejects them. Marked images from those two sources get their size check only when you send the Messages request.